Bedrock, the identity provider, Secrets Manager, ECR and CloudWatch Logs are the destinations a Claude apps gateway reaches when it is deployed on ECS Fargate with the example Terraform module from anthropics/claude-code. Its tasks are placed in private subnets and are not given a public IP address, and every one of those outbound connections passes through a single kind of exit: the NAT gateway.